**Getting a cutout for product shots, stickers, profile pictures or designs**

Product shots, stickers, profile pictures and designs are the four uses given for one Claude marketplace plugin that separates a subject from its background. The input is a photo or image held in the person's MegaScenes library, and the output is the cut-out subject on a transparent PNG. In the Claude marketplace, this plugin goes by the name Background Remover.